Instructions, repositories, plugins, credentials, and domain entries together make up what Claude Tag calls a Bundle's contents. The term matters when the Claude Tag API (beta, for Claude Enterprise organizations only) refuses an edit: certain Bundles accept content changes only through claude.ai. The on-call Bundle is one case. The fix for such a Bundle is to hand the edit to someone with the right to change it in claude.ai.